**`max_turns` and plan mode kept my Agent SDK runs in check. What are the matching options when I create a managed agent?**

You rebuild both in your own client. Anthropic runs the agent loop in Claude Managed Agents (beta), and the tradeoff is that a few things the Claude Agent SDK did automatically become your responsibility.

For `max_turns` (`maxTurns` in TypeScript), keep the turn count client-side.

For plan mode, split the work across two sessions. The first is a planning-only session that produces the plan, and the second session runs that plan. You don't need a new setup for each run, because the agent and the environment are created once and reused across sessions.